**Isolating a runner before measuring processes and threads**

Finding out how many processes and threads one Claude Code cloud session needs starts with isolation. Sessions go to an environment, never to a specific self-hosted runner, so the test runner must be alone in its environment; creating an environment for the test achieves that. It should also have its container or systemd unit to itself, on a host or Kubernetes node where no other runner runs. Launch it with `--capacity 1`, which allows one session at a time, and locate its cgroup directory before any session begins. Self-hosted environments are a Team and Enterprise public beta.